`status` is a computed field on the deployment object that the Claude Managed Agents beta endpoint `POST /v1/deployments` returns. A deployment is a configured instance of an agent, bound to an environment, credentials, initial events and an optional schedule. The field takes two values: `"active"`, meaning the deployment can run sessions, and `"paused"`. There is no separate archived value. An archived deployment still reports `"active"`, and its `archived_at` field holds the archive time:

```json
{
  "type": "deployment",
  "status": "active",
  "archived_at": "2026-03-20T08:00:00Z"
}
```